**Q: How do I find out what our Pact consumer tests are missing? We have plenty of them, but I can't tell where the gaps are.**

The Swagger Contract Testing plugin in the Claude marketplace has a skill for this, named pact-coverage. It runs a coverage check that looks for the parts of an API that existing Pact consumer tests do not exercise. The check spans four things: API operations, status codes, required fields in request bodies, and required fields in response bodies. So it goes further than asking whether an operation is tested at all. The plugin also has an agent with the same name, pact-coverage, which runs Pact consumer coverage.